**Our old Text Completions code put the start of Claude's reply straight into the prompt string. How did the Messages API handle the same trick back then?**

It used the role of the last message. According to a reference answer in the evaluation set of the July 2024 Claude Cookbook guide "Retrieval augmented generation", the Messages API continued a partial response when the last message had the assistant role. The Text Completions API instead allowed pre-filling the response, meaning writing its opening text yourself, directly in the prompt string. The evaluation refers to both mechanisms as mid-response prompting.

That reference answer was written for older, Claude 3-era models, so treat it as a description of how those APIs behaved in July 2024 rather than a statement about current models.